**`budget` on a session is create-only**

`budget` is the hard cap on a session's list-priced spend in the Claude Managed Agents beta, with `amount` given in cents as an integer string (`"500"` is $5). It has to be present in the CreateSession request to exist at all. Afterwards, a session update (`client.beta.sessions.update` in the Python and TypeScript SDKs) can change the budget or remove it. An update can never add one, so a session created without a budget cannot gain a cap later.